Microsoft sign-in for the Claude for Microsoft 365 add-in requires an admin to grant admin consent for the Entra app's permissions. A gateway that takes an ID token needs four Microsoft Graph delegated permissions: `openid`, `profile`, `email`, and `User.Read`. For Foundry, the app needs the Azure Cognitive Services delegated permission `user_impersonation`, and members need the Cognitive Services User role on the resource.